Developers on Amazon Bedrock, Google Cloud, Microsoft Foundry, or the Claude API gained a new model on May 28, 2026, one that handled a 1M token context window by default on each of those platforms. It could produce up to 128k output tokens, and its tools and platform features matched those of Claude Opus 4.7. Anthropic called it its most capable model at launch. That model was Claude Opus 4.8, requested with the ID `claude-opus-4-8`.